**Q: We're about to roll out Claude Cowork. What groundwork is worth doing before the team starts handing it tasks?**

"Don't skip the setup" is the advice from Jon Blackwell, Manager of Business Systems at HubSpot. Blackwell recommended investing time upfront in four things: establishing connections to the team's tools, identifying relevant pre-built skills, configuring settings that fit the workflow, and building out a thorough personal context file. The reasoning Blackwell gave in Anthropic's Q&A with HubSpot leaders was that the more context Claude has, the more useful its outputs will be. Blackwell suggested that teams think of setting up Claude Cowork less like configuring software and more like onboarding a new teammate.